`hello-mcp` is the Docker Compose service that runs the sample MCP server in the MCP tunnels quickstart for Claude Platform (research preview). It starts from `python:3.13-slim`, works in `/app`, and mounts the Python server script read-only. Its command installs the `mcp` package and then launches the script.

```yaml
hello-mcp:
  image: python:3.13-slim
  working_dir: /app
  volumes:
    - ./hello_server.py:/app/hello_server.py:ro
  command: sh -c "pip install --quiet mcp && python hello_server.py"
  restart: unless-stopped
```